**I validate file size before uploading. Is that check enough for prompting too?**

*New to the Claude API. My app rejects anything over 500 MB, so I figured whatever passes can be sent to Claude.*

The check protects the upload, but a second limit applies when the file is used. The 500 MB figure is the most that the Files API stores per file. When a `/v1/messages` request references the file by its `file_id` (the identifier returned at upload), the file also has to fit the context window.

If the file is bigger than the context window, the request is rejected with a 400 "exceeds context window size" error. A 500 MB plain text file shows the gap: it is within the Files API's size limit, yet using it in a Messages request fails.